`clear_thinking_20251015` is the beta context editing strategy that manages earlier `thinking` blocks on the Claude API. If a request omits it, the model's class and version decide what is preserved. Claude Opus 4.1 and earlier, Claude Sonnet 4.5 and earlier, and Claude Haiku 4.5 and earlier keep thinking only for the turn in progress. No Fable or Mythos model has that default.